**When a business tool has no official connector**

Some owners rely on software that lacks an official Claude connector. The Claude for Small Business plugin handles this case in a set order: identify the system, look in the Claude connector directory in case a connector already exists, and use Zapier to make the link if the directory has none. The skill that carries out these steps is named `build-connector`.